The signature check opens the **Serve the new certificate** step when you replace a setup-created certificate authority (CA) on a Claude Enterprise MCP tunnel. It confirms that the stored CA signed the stored server certificate. On Docker Compose, run it from the deployment directory:

```bash
sudo openssl verify -no-CApath -no-CAstore -CAfile data/ca.crt data/tls.crt
```

Continue only if the check prints `OK`. Otherwise, revoke nothing.